**Q: We add and drop seats on our Claude Team plan fairly often. When do those changes affect the pooled Claude API credit?**

Additions and removals run on different schedules. A seat you add is counted starting with the next billing month's credit. A seat you remove remains on the plan until the plan renews, and the credit might be lower after that point.

For example, three Standard seats ($20 USD each) plus two Premium seats ($100 USD each) yield $260 USD a month. Add one Premium seat and the following month's credit is $360 USD. However many seats you add, the shared pool never goes above $500 USD.